**Q: We run Claude Code with structured output against a JSON schema. Our Stop hook returned a block and the turn ended anyway. Was the hook skipped?**

Structured output doesn't cause it to be skipped: when Claude returns structured output that matches your JSON schema, Claude Code runs the `Stop` hook. What changes is the hook's power to extend the turn. A `Stop` hook normally keeps Claude working either by blocking (`"decision": "block"` or exit code 2) or by returning `hookSpecificOutput.additionalContext`. After schema-matching structured output, the turn can end even if the hook does either of those things. Don't count on a `Stop` hook to force more work in that situation, although it still executes.